An IT administrator at a furniture retailer has been asked by the marketing team to approve a connection between Claude and their campaign account. Before agreeing, he wants to know how much ground the connection covers.

The Brevo plugin's page in the Claude marketplace lists 21 tools, the named operations that the plugin provides to Claude. Grouped by their name prefixes, they cover:

- the account (1 tool) and senders (1)
- contacts (3), attributes (1), lists (2), contacts from a list (1) and segments (1)
- email campaigns (3) and A/B test analytics (1)
- SMS campaigns (3)
- templates (4)

Seventeen names contain "get", three contain "create", and one is `templates_send_test_template`. No listed name refers to deletion, which matches the listing's statement that Claude will never delete anything on the user's behalf.